Document indices accompany the citations that the Claude API returns when the citations feature is enabled. An index identifies which supplied document a supporting passage came from. Numbering is 0-indexed according to the list of all documents in your original request, spanning all messages. In a request that holds a style guide followed by a glossary, index 0 refers to the style guide and index 1 to the glossary.